**Client privacy safeguards in MCP elicitation**

Elicitation is the Model Context Protocol (MCP) feature that lets servers request information from users. In protocol version `2026-07-28`, clients apply two privacy safeguards to it: they warn about suspicious requests, and they let users review form data before sending it. These client behaviors sit alongside a rule for servers, which must not ask for sensitive information such as passwords or API keys in form mode, the mode where the client collects structured data from the user.